Upload brand files, the option that drafts a Claude design system from logos, fonts, guidelines and similar files, produces a first draft that is deliberately small. Claude then asks whether the draft is enough or whether to take it further. If the files don't show a value, Claude is designed to ask before filling it in. Design systems are in beta on Pro, Max, Ultra, Team and Enterprise plans and aren't on the Free plan.